Dele runs his team's build machines. He has been moving cloud login folders aside by hand before letting Claude Code run shell commands, both on Linux laptops and on the team's self-hosted runners, and he'd like to drop that routine.

Claude Code's Bash sandbox, which restricts the shell commands Claude runs, does part of this job by default. On macOS, Linux, and WSL2 it hides a built-in list of credential locations, such as `~/.aws`, `~/.azure` and `~/.gnupg`, from sandboxed commands. That includes sandboxed commands on self-hosted runners.

He should confirm that each machine runs Claude Code v2.1.341 or later, which this behavior requires. Two limits matter. Some Claude Desktop sessions leave these locations readable, and the list applies only to sandboxed commands, so anything running outside the sandbox can still read them.